**MCP servers from Claude Desktop don't show up when I run `claude` in my terminal. Bug?**

This is expected. The standalone Claude Code CLI does not read MCP servers out of `claude_desktop_config.json`, the file that holds the Claude Desktop chat app's servers. The desktop app's local Code tab sessions do load them, which is why the two look different.

On macOS and WSL, you can import them with one command:

```bash
claude mcp add-from-claude-desktop
```

It copies those servers into `~/.claude.json`, a file whose MCP servers work in both the CLI and local Desktop sessions.